Replacing a user profile on Claude Platform is the procedure for an end customer who asks you to erase their data but remains your customer. Create a new user profile, switch the customer's requests over to the new `uprof_` ID, and then delete the old profile with `DELETE /v1/user_profiles/{id}`. If you offer this customer zero data retention (ZDR), read the special rules for replacing a user profile before you begin.